When something failed in the Claude Science desktop app (now closed, with Claude Science in Claude), the app sent a record of the kind of error and its location within Claude Science's own code. Alongside that came the latest telemetry events and three version numbers: app, runtime and operating system. These error reports were delivered to the error-reporting service that Anthropic uses.